**I reused my status-based handlers, like `RateLimitError`, for streaming Claude API calls. Surely they catch mid-stream errors the same way?**

They don't. Once a stream has started, the API sends errors as error events, and the HTTP status on such an error is either the stream's 200 or missing. A branch tied to one status, such as Python's `anthropic.RateLimitError` for 429, won't match it. Neither will a class for one error code, such as `anthropic.EnforcedSpendLimitReachedError`. Catch the general type instead, which is `anthropic.APIStatusError` in the latest Python SDK, and check `error.type`, exposed there as `e.type`. A comparison like `e.type == "overloaded_error"` identifies an overload. Your existing branches still apply to requests that fail before the stream starts.